# Design note: planning for skills from MCP servers in Claude Code

**Background.** An MCP server can supply Claude Code with skills as well as tools. These skills need Claude Code v2.1.331 or later, and skills from claude.ai connectors need v2.1.347 or later.

**Two controls.** Control is split by server type. The Boolean setting `disableDirectMcpSkills`, valid only in managed settings, turns the skills on or off across an organization for every server that isn't a claude.ai connector. Connector skills are controlled separately, by an Owner, through the **Skills over MCP** switch in Organization settings > Connectors (https://claude.ai/admin-settings/connectors).

**The default and its change.** The key is unset by default. In that state the skills it covers are off on cloud providers, and off for Team and Enterprise members who sign in to claude.ai with `/login`. On January 21, 2027, MCP skills turn on by default for Team and Enterprise plans, so an unset key stops keeping them off for those plans.

**Decision for an organization that wants them off.** An administrator sets the key to `true` in managed settings before January 21, 2027:

```json
{
  "disableDirectMcpSkills": true
}
```

**Effects of `true`.** Skills from non-connector servers turn off, while the same servers keep offering their tools. The claude.ai connectors keep their skills, so an organization that wants those off as well needs its Owner to use the switch. A `true` in any admin source keeps the skills off, whatever another source says.